A market research firm builds an agent on Claude Managed Agents that compiles competitor briefs. Weeks later, a developer notices that old session transcripts still exist, even though the firm has an agreement that its API prompts are not stored.

This is expected. Legacy zero data retention (Legacy ZDR), under which Anthropic does not store prompts or responses at rest after the API response returns (except to comply with law or combat misuse), does not cover Claude Managed Agents. Managed Agents is a stateful resource: its session transcripts persist until you delete them. A firm that wants old transcripts gone has to delete them itself.

Self-hosted Claude Managed Agents is the exception, because with it you store the transcripts yourself. A team that prefers to hold transcripts in its own storage can consider that option.